An organization that wants Claude in Docs, Sheets and Slides for a whole domain, or only for selected groups, can have its Google Workspace admin deploy the add-on from the Google Admin console. The other route is an install from the Google Workspace Marketplace, and who may install is something Workspace admins can control. The add-on in question is Anthropic's Claude for Google Workspace, which is in beta.